Two splits, 82% vs 18% and 60% vs 40%, record how Diode Computers' electrical engineers chose between reference designs in blind head-to-head evaluations. A caption in an Anthropic article dated December 12, 2025 gives the wider margin for the comparison with Sonnet 4 and the narrower one for the comparison with Opus 4. In both matchups, the larger share went to Claude Sonnet 4.5.